**Q: I live in my terminal and my editor. Is there a Claude coding tool that won't make me switch to another window?**

Use Claude Code. It is an agentic coding tool, meaning it acts on your project: it understands the codebase, executes commands and carries whole development workflows through from natural-language instructions. You can run it in the terminal next to the IDE and development tools you already have, so no separate interface is needed. It also works inside an IDE, in the browser and in Slack. Its strongest areas are software development, finding your way around a codebase and git workflows.